The client SDK described in SEP-3415 (MCP Events Extension, non-normative guidance, created 2026-10-05) manages the mechanics of event delivery transparently. Its duties are delivery mode selection, poll loops, push stream lifecycle, webhook refresh cycles, cursor tracking, deduplication by `eventId`, gap and `truncated` handling, and reconnection. A cursor is the opaque, server-defined marker used to resume after a disconnect, and `truncated: true` signals that events were skipped.